A podcast platform generates fixed episode summaries with Claude and classified the feature as non-promptable, meaning the product reliably limits instructions, output, or both. The next sprint adds a "refine this summary" box. Since the feature was already reviewed for Enterprise Frontier Safeguards (EFS), nobody scheduled another look.

The review has to be repeated before the box ships. Classify an offering again before making any of these changes:

- Adding a chat box, a custom instructions field, or an API
- Showing Claude's output where only your own data used to appear
- Letting people edit or extend a result by prompting
- Accepting a new kind of content, such as links or file uploads

The refine box lets people edit a result by prompting. The team asks again whether users can instruct Claude in their own words and get whatever they request. Two yes answers make it promptable.